**Q: A colleague says I should just pick whichever Claude model tops the published comparisons. Is that good enough for my extraction prompt?**

No. Claude's models really do differ in capability, speed, and cost, but no published comparison has ever seen your specific prompt, so none of them can tell you how a model will do on your task. Your colleague's word and your own instinct have the same gap. Measure how often each model gets your task right, and only after that look at what each one costs. Think of buying a ladder to reach the top of a wall: you find out which ladders reach before comparing prices, and then you buy the cheapest of those that do.